Which student errors mean a prerequisite gap and which mean an on-grade confusion is settled before write-up in the k12-check-for-understanding skill from anthropics/k12-teacher-skills. Claude draws this error line while also identifying what students must already understand and what is new at this grade but not yet formalized as it will be later, called the standard's unique demand. Prior standard codes are retained so the teacher guide can send a prerequisite-gap response to a named standard. All three come from the Learning Commons Knowledge Graph results of `find_standards_progression_from_standard`.